Apply unified HIPAA configuration is the button in Organization settings > Data and privacy that a Claude Enterprise Primary Owner with a verified email address uses when moving from chat only or from Claude Code and Cowork (local mode). After selecting it, review the changes, download the Implementation Guide (and the Business Associate Agreement, or BAA, if none is on file), and have legal and compliance teams review both. Confirming accepts Anthropic's updated BAA. Settings begin turning off immediately, it can't be undone, and earlier settings aren't restored automatically. Pick a quiet time and keep an Owner available to turn features back on.